"Claude for nonprofits in action: getting started" on Claude Academy includes a step in which a tool gets connected during setup. While Claude is learning where the organization keeps everything, there is one tool that it can't reach yet. The user, an operations lead new to Claude, makes that connection herself, and Claude then saves its map of the organization's locations to memory.